The `standup` skill in Anthropic's Engineering plugin (repository `anthropics/knowledge-work-plugins`) opens with front matter that names it, describes it and gives an argument hint. The description lists four situations for using it: preparing for daily standup, summarizing yesterday's commits, PRs (pull requests) and ticket moves, formatting work into yesterday/today/blockers, and structuring a few rough notes into a shareable update.

```
name: standup
argument-hint: "[yesterday | today | blockers]"
```